A support director suspects that customers who want to pay more are getting lost in his automated help channel, but no report shows it. He asks whether recorded calls could reveal such a thing. At OpusClip they did, and Anthropic's case study says this is what tipped the company's decision for Claude Code. When the revenue team started feeding call transcripts into Claude Code, it surfaced a conversation with a customer who had tried to upgrade their plan six times in two weeks but kept getting routed incorrectly by OpusClip's support chatbot. The issue had gone undetected until then. That customer signed a $20K annual plan the same day. Once the routing issue was fixed, the channel generated more than $200K in additional pipeline, meaning prospective sales.